`dotnet run` is a poor tool for learning type names in the Claude API C# SDK when it is used to launch a reflection probe, a program that dumps the SDK's members. Its first compile is slow enough that many environments move it to the background, which leaves the developer stuck in a polling loop. For class and property names, scanning the installed package is fast and sufficient, with `<term>` replaced by part of the name being sought:

```bash
strings ~/.nuget/packages/anthropic/*/lib/*/Anthropic.dll | grep -i <term>
```